**`install-agent-sandbox.sh` on a cluster that already has a controller**

`install-agent-sandbox.sh`, the script that installs the Agent Sandbox controller for self-hosted Claude Managed Agents sandboxes on non-GKE Kubernetes clusters, holds back when something is already there. If the cluster has a controller or its CustomResourceDefinitions, the script changes nothing and prints what it found. The exception is a controller whose image names the recorded digest. An image named by tag alone does not count as naming that digest.